Who created the session behind a tool call? A self-hosted Claude Managed Agents server answers in the call's agent token, with the creator's subject in `actor_sub` and the sign-in issuer's `issuer_url` in `actor_iss`. Don't read them as the creator's approval of that call. The switch is `agent_identity.actor.enabled` (`CMA_AGENT_IDENTITY__ACTOR__ENABLED`), `true` by default. The claims are also omitted when the `auth.issuers` entry has a `subject_claim` other than `sub` or `oid` and its `stable_subject` is `false`.